# The compaction event in Claude Code telemetry

When conversation compaction completes, Claude Code sends an OpenTelemetry event named `claude_code.compaction`. Like the `hook_plugin_metrics`, `subagent_completed` and `feedback_survey` events, it includes every standard attribute along with `event.name` (here `"compaction"`), an ISO 8601 `event.timestamp`, and the per-process ordering counter `event.sequence`.

The remaining attributes describe the operation itself. `trigger` separates `"auto"` compactions from `"manual"` ones. `success` holds the string `"true"` or `"false"`, and a failed compaction carries its message in `error`. `duration_ms` gives the time taken. `pre_tokens` and `post_tokens` are the token counts before and after, and both are approximate.

## Precomputed summaries

Auto-compaction is able to prepare a summary in the background, ahead of the moment when the context window fills. The attribute `precompute_reuse` records whether a given compaction made use of that prepared summary. It is not present on every event. Claude Code sets it in two situations only: when `trigger` is `"manual"`, and when `trigger` is `"auto"` and the compaction is an idle compaction in an interactive terminal session.

| `precompute_reuse` | Outcome |
|---|---|
| `"hit"` | The prepared summary was reused |
| `"miss_custom_instructions"` | A fresh summary was computed |
| `"miss_hook"` | A fresh summary was computed |
| `"miss_not_ready"` | A fresh summary was computed |

Each of the three miss values names the reason that a new summary was produced in place of the prepared one. An automatic compaction outside the idle, interactive-terminal case has no `precompute_reuse` value at all, so its absence says nothing about reuse.